**Review notes on a Claude Tag rollout plan (Enterprise plan)**

These comments address a draft plan for Claude Tag, Claude working in the company's Slack.

**Draft: "Set Claude Tag to mention-only for the whole organization."**
No such setting exists. `How Claude participates` is set per channel, and like the muting commands it is guidance that Claude Tag follows. If security wants an enforced boundary, use the spend limit, `Who can tag Claude`, a blocked connector, the `Enable Claude Tag` switch or a scope's enable switch.

**Draft: "Turn off `Enable Claude Tag in this workspace` to shut down the sales workspace."**
This is incomplete. The switch stops Claude Tag in that workspace, but any channel beneath it with its own On setting keeps running. Add a step that sets those channels back to `Inherit`. For a single channel, the matching switch is `Enable Claude Tag in this channel`.

**Draft: "Ask people outside the pilot not to use it, and ask members not to use one particular connector."**
Replace both requests with controls. `Who can tag Claude` decides who can use Claude Tag at all. A connector blocked under Organization settings › Connectors is stopped when a member's own connectors serve their request in a channel.

**Draft: "Watch the bill weekly."**
Set the spend limit as well. It stops new work in a channel once either limit is reached.

**Draft: "Let channel memory teach Claude Tag each team's rules."**
Put the rules in `Channel instructions` on the channel's Configure page. That standing guidance is read in every session there and outranks channel memory. Use it for tone, scope, what goes to a human, and what is never touched.